In Claude Managed Agents (beta), the choice between a cloud environment and a self-hosted sandbox sets who secures the sandbox, the place where the agent's tools run. With a cloud environment, Anthropic secures the sandbox. With a self-hosted sandbox, the job belongs to you, and it covers two things: isolation and hardening. Cloud is the recommended option unless the tools must run on infrastructure that you control.